**Q: We plan to compare what our agent remembered in January against June. Will January's snapshots still be around by then?**

Don't count on it. Claude Managed Agents memory stores (beta) save a snapshot, called a memory version, for every change to a memory, and each one is kept for 30 days after it's written. Past versions might be deleted once that period ends, so a January snapshot may be unavailable in June. The recent versions of a live memory are always kept whatever their age, but that exception doesn't cover the rest of the history.

To hold on to history for longer, export the versions through the API while they are retained. In Python, `client.beta.memory_stores.memory_versions.list()` finds them and `client.beta.memory_stores.memory_versions.retrieve()` returns each one's full `content`.